**Quick one: after migrating off the Skills beta, what replaces types like `CreateSkillResponse` and `GetSkillResponse`?**

On the Claude Skills API, which manages Agent Skills and their versions, requests made without the `skills-2025-10-02` beta header use four response types:

* `Skill`
* `SkillVersion`
* `DeletedSkill`
* `DeletedSkillVersion`

The beta had one type per operation, which is where names like `CreateSkillResponse` and `GetSkillResponse` come from. The current names describe the object and no longer the call. Migration is optional, and requests that keep sending the header still return the beta shapes. When you do remove it, update any code that references the per-operation types to use these four.